**One user turn that carries both a chart and a question**

An app lets people upload a chart and ask about it, so the picture and the words must travel together. With the Claude API Python SDK, both fit in a single user message once its `content` becomes a list instead of a string. The chart goes in a block of type `image`, whose `source` supplies the picture, and the question goes in a block of type `text`. Image before text is the order that Anthropic's examples use. Here `image_data` is the chart as a base64 string:

```python
content = [
    {"type": "image", "source": {"type": "base64", "media_type": "image/png", "data": image_data}},
    {"type": "text", "text": "Which bar is tallest?"},
]

response = client.messages.create(
    model="claude-opus-5-6",
    max_tokens=16000,
    messages=[{"role": "user", "content": content}],
)
```